**Q: My reading is that Anthropic wants fewer human approvals on code changes, but only after stronger safeguards are in place. Have I understood that correctly?**

You have. The authors of "The path to an AI-native SDLC" (December 17, 2026) say that moving more changes toward fewer human approvals should be the stated goal, since bottlenecks otherwise remain. They call it a common misconception that this means the enterprise takes on more risk. The aim is to focus reviewers on the changes that carry the most risk, and to lighten review on lower-risk changes as your data supports it. Safeguards come first: put guardrails in place to monitor changes, and use AI, such as code review, to reduce the burden on reviewers before you reduce approvals.